Kofi is turning a hiring spreadsheet into automated invitations for his startup's Claude Console organization. One row is an accountant, one an engineer, one a Claude Code user, and one the new head of IT, marked "admin".

Admin API invites record the organization role that a person gets on accepting. For Console organizations the API accepts four roles: `user`, `developer`, `billing`, and `claude_code_user`. In the Python SDK (`anthropic>=1.1.0`), the accountant's invite looks like this:

```python
import anthropic

client = anthropic.Anthropic(profile="admin")
client.beta.organization.invites.create(email="accountant@example.com", role="billing")
```

The fourth row needs different handling. The `admin` role can only be granted in the Console, so Kofi's script can't assign it. He can invite the head of IT under one of the four accepted roles and grant `admin` in the Console afterwards.